**Q: Claude Sonnet 5.5 works fine as the advisor for my Claude Opus 4.8 agent. Can I flip them, with Sonnet 5.5 doing the work and Opus 4.8 advising?**

No, that pairing runs one way only. In the Claude API's advisor tool (beta), the model doing the work is the executor. Claude Sonnet 5.5 may advise Claude Opus 4.8 and Opus 4.7 executors, but a `claude-sonnet-5-5` executor accepts neither as its advisor.

Eleven models can advise a Sonnet 5.5 executor: Claude Mythos 5.2, 5.1 and 5; Claude Fable 5.2, 5.1 and 5; Claude Opus 5.6, 5.5 and 5; and Claude Sonnet 5.6 and 5.5. The flipped request would return a `400 invalid_request_error` naming the pair.